**New here. What actually makes Claude decide to suggest one of the apps I've connected? An example would help.**

The trigger is the subject of your conversation. Claude pays attention to what you're asking about, and when an app you have connected matches that context, Claude suggests it right in the thread, even though you never mentioned it.

Two examples show how this goes. With AllTrails connected, a question about a weekend hike can lead Claude to pull up trails nearby. With Instacart connected, a request for help putting together a dinner can lead Claude to start building a cart. Starting a cart doesn't mean placing an order: Claude checks with you before it buys anything on your behalf.